Strict tool use is stable on every platform that offers it. The feature, which makes Claude's tool inputs follow a JSON Schema when a tool has `strict: true`, is available on:

- Claude API
- Amazon Bedrock
- Amazon Bedrock (bedrock-runtime)
- Claude Platform on AWS
- Claude Models on Google Cloud (Anthropic managed)
- Claude Models on Google Cloud (Google managed)
- Microsoft Foundry

The feature's overall status is stable as well.